**Our designer-turned-developer works in the Code tab of Claude Desktop, and her usage never lands in her team's total. Is there something different about Desktop?**

Yes, the Code tab has its own requirements. When her `spend.metered` events on the Claude apps gateway contain neither `billing_group` nor `billing_group_ignored`, check the conditions for applying a gateway policy's `code` settings in the Code tab. Including Code tab spend in a group's total depends on meeting those conditions first and then putting a setting, such as `attributionProject`, under the policy's `code` key. In that same edit, rename every `cli` block to `code` so the gateway can start. Spend from Cowork, Chat, and other Code tab sessions can be missing from the total.